# `SubagentHandback` and the subagent's report

`SubagentHandback` is a tool through which a subagent delivers its report before it stops, on Claude Code v2.1.271 or later. For a subagent that runs with this tool, `last_assistant_message` in `SubagentStop` input holds only its closing text, if any, which is not the report. The report is the call's `message` input. A `PreToolUse` or `PostToolUse` hook matched on `SubagentHandback` receives it as `tool_input.message`.

```json
{
  "hooks": {
    "PostToolUse": [
      {
        "matcher": "SubagentHandback",
        "hooks": [
          { "type": "command", "command": "/path/to/script.sh" }
        ]
      }
    ]
  }
}
```